Some bootstrap endpoints, the HTTPS handlers that admins host to give the Claude for Office add-in per-user configuration, are already protected by network isolation, mTLS or a different auth layer invisible to the add-in. For those, the claude-for-msft-365-install plugin's bootstrap command considers an anonymous request acceptable. A request is anonymous from the add-in's side, with no `Authorization: Bearer <entra_token>` header, whenever the manifest leaves out `entra_sso=1`.